Artifact approval in Claude Code changed in version 2.1.327 for organizations that require approval of each new artifact. An artifact that only a plugin created or allowed can be refused. In addition, a session with nobody to ask refuses a new artifact at once and shows no permission prompt. Both changes are tied to organizations with the per-artifact approval requirement.